Priya, a data analyst, installs Claude Code on her laptop, types `claude` in the terminal and gets `command not found: claude`. Her colleague on Windows sees `'claude' is not recognized`. Both messages are PATH problems. PATH is the list of directories that a shell searches when someone types a command name, and the remedy is to fix it so that the shell finds `claude`.

Two related symptoms share one specific fix. When Claude Code reports `Native installation exists but ... is not in your PATH`, add the install directory to PATH. When the PowerShell installer completes but `claude` is not found or shows an old version, add the install directory to PATH as well, then open a new terminal before trying again.

One Windows case differs: `'claude' is not recognized` right after an update calls for restoring `claude.exe` from its backup.